Which dependency line do you edit when migrating from Amazon Bedrock to Claude Platform on AWS, whose SDK client is in beta? A Ruby project on `anthropic` or a PHP project on `anthropic-ai/sdk` keeps its package name. A Rust project replaces `anthropic --features bedrock` with `anthropic --features aws`. In Java, `com.anthropic:anthropic-java-bedrock` gives way to `com.anthropic:anthropic-java-aws`. C# drops `Anthropic.Bedrock` for `Anthropic.Aws`, and TypeScript drops `@anthropic-ai/bedrock-sdk` for `@anthropic-ai/aws-sdk`. Python projects move from `anthropic[bedrock]` to `anthropic[aws]`.